An IT services provider is deploying the same per-employee Claude cap tool for two clients, a furniture maker and a veterinary clinic network. Both are on Claude Enterprise, which the Spend Limits API requires, but one is billed by usage and the other by seat. The developer's setup checklist has to differ.

For the client on a usage-based Enterprise plan, usage credits need no setup.

For the client on a seat-based Enterprise plan, usage credits must be turned on first. The switch is in claude.ai Organization settings (https://claude.ai/admin-settings/usage), and its label reads either **Turn on usage credits** or **Enable extra usage**. If the developer's contact cannot flip it, the client's primary owner, an organization owner, or its Anthropic account team can help.

The support article "How am I billed for my Enterprise plan?" explains how to tell which plan type an organization has.